**`--model` and `--judge-model` in `claude plugin eval`**

`--model <model>` chooses the model for the agent under test when Claude Code's `claude plugin eval` (v2.1.269 or later) runs a plugin's cases. Without it, each case's `model` applies, then `ANTHROPIC_MODEL` if set, then Claude Code's default. `--judge-model <model>` chooses the model that scores `llm` and `baseline` graders, and defaults to the model for background tasks. In CI, pin `--model` so a model rollout is not mistaken for a plugin regression, and pin both options so scores remain comparable over time.